**Why a sweep may not end with a single pick**

Two cost questions are asked of a Claude API latency comparison: what is best without paying more than today, and what is best inside the cost limit. One combination of model, effort and thinking may answer both, or two different ones may. Any other combination tied with either answer stays alongside it. After the full eval of the sweep, this group is what a measured latency search calls the configurations carried forward.